An in-place upgrade to the Claude Team plan, in which the existing organization becomes the Team organization, cancels the user's individual Pro or Max subscription automatically. The unused portion of the billing period is returned as a prorated refund. The refund usually shows up immediately, although it can take a few days after the Team payment clears.